**Q: What are the request parameter classes called for Claude's beta message and token-count calls in C#? Autocomplete shows `BetaMessage` and friends, but nothing prefixed for the params.**

They are simply `MessageCreateParams` and `MessageCountTokensParams`. In version 13.1.0 of the Anthropic C# package, the `Anthropic.Models.Beta.Messages` namespace applies its prefix inconsistently, and these two classes go without it. Message and block types do carry it: `BetaUserMessageParam`, `BetaMessage`, `BetaToolUseBlock`, and all of the block param types. A single beta call therefore mixes both styles:

```csharp
using Anthropic.Models.Beta.Messages;

var betaParams = new MessageCreateParams
{
    Model = "claude-opus-5-6",
    MaxTokens = 16000,
    Messages = messages,
};
BetaMessage resp = await client.Beta.Messages.Create(betaParams);
```

Importing `Anthropic.Models.Messages` in the same file makes the unprefixed names ambiguous (error CS0104).